Why would a streaming response from an executor model stop producing text right after a `content_block_stop` event? If the block that just closed was a `server_tool_use` block with `name: "advisor"`, the executor has handed off to a higher-intelligence model, and that model's run does not stream. Expect silence apart from ordinary SSE `ping` keepalives at intervals of about 30 seconds, and possibly none at all when the call is short. This pause is the normal streaming behavior of the advisor tool, a beta feature of the Claude API.